**Q: If Claude Tag is going to act as a Google Cloud service account, I need to give it Service Account User, right?**

No. The service account form of a Claude Tag Google Cloud identity connection works without that role's `iam.serviceAccounts.actAs` permission, and you should avoid granting it. The **Service Account User** role (`roles/iam.serviceAccountUser`) includes `iam.serviceAccounts.actAs`, which lets Claude attach a service account to a workload it can create. Claude's own code could then run as that service account and obtain a Google credential usable outside Claude.

The role the service account form does need is **Workload Identity User** (`roles/iam.workloadIdentityUser`), granted on the service account's own IAM policy. Keep `iam.serviceAccounts.actAs` away from both the federated identity and the service account, whichever form you use.